Session metadata can carry what a webhook bridge needs to deliver a reply, which keeps the bridge stateless. On Linear's Agent Platform, one example writes the Linear session and organization IDs into the metadata of the Claude Managed Agents session that it creates on an `AgentSessionEvent`. When the `session.status_idled` webhook arrives, those stored IDs are read back and the answer is posted as a comment. The example is Managed Agents: Linear, from Anthropic's claude-quickstarts repository.